An HR generalist at a construction company has only a few minutes before a call and wants to begin using her employment tools today. The quick path of the `cold-start-interview` skill, in the claude-for-legal `employment-legal` plugin, is described as taking 2 minutes. When she runs `/employment-legal:cold-start-interview` and chooses quick, Claude asks only Part 0 (role, practice setting and integrations) and her jurisdictional footprint, meaning the states and countries with employees. Everything else in the configuration file is written with `[DEFAULT]` markers. That gives her working defaults for termination risk flags, severance posture and handbook policies. The closing message cautions that when a skill's output feels off, it is usually a default she should tune, and it says the output will tell her which one.